**`www.googleapis.com` is a shared host**

`www.googleapis.com` serves several Google APIs, which makes it a shared host. On Claude Code's self-hosted Agent Proxy, shared hosts must stay out of the `allowed_hosts` list of an `aws_credentials` or `gcp_access_token` entry, the entry types whose calls run as the proxy's own cloud identity. The rule doesn't depend on `SELF_HOSTED_AGENT_PROXY_BLOCK_DANGEROUS_CLOUD_CALLS`: whether or not that environment variable's best-effort blocks are on, don't list `www.googleapis.com` or another shared host.